Omar, the lone technician at a chain of bike shops, has gone through every step of connecting OneLogin to Claude twice and sign-in still isn't working. His draft message for help says only "SSO is broken, please advise."

For issues with OneLogin single sign-on (SSO), the Claude Support team is the right contact, and the request should include two things: the company's OneLogin domain and a screenshot of the SAML configuration. Omar adds both before sending.

Support is for problems with the setup, not for obtaining configuration values. The Audience (Entity ID), ACS URL and SCIM credentials come from the WorkOS setup flow in the Claude organization's settings. OneLogin SSO is available for Team plans, Enterprise plans and Console organizations with a parent organization.